**Troubleshooting: a URL from my site already appears in Claude's answers**

*Symptom.* You own a website, and one of its URLs is showing up in Claude outputs that use web search. You want access to it blocked.

*Direct fix.* Email Anthropic a request to block access to the URL. This route is meant for URLs that are already appearing in Claude outputs, and it covers all content types. The request has to include information that proves you own the URL. The proof can be:

- an ICANN registration
- a WHOIS lookup result
- a domain registration payment receipt
- an SSL certificate
- use of a domain-specific email address

*"I added a password and the page still appears."* Password-protecting files limits access to authorized users and prevents the content from appearing in Claude outputs that rely on web search, whatever the content type. For content that was already in the search results, removal happens eventually and is not instant, so a page may linger for a while after you lock it. Confidential or private content needs password protection in any case, since that ensures only authorized users can access it.

*"I want to block more than this one URL."* Site owners can also disallow Anthropic's bots, following Anthropic's published instructions. That is a way to block a website from Claude web search, and like the ownership request, it applies to all content types.